Some Claude Code users had the following in their settings to turn on the Explanatory output style:

```json
{
  "outputStyle": "Explanatory"
}
```

That output style setting is now deprecated, and the migration path is a plugin rather than a different setting value. Anyone who used it can get the same behavior, the plugin's README says, by installing Anthropic's Explanatory Output Style plugin, provided they accept the token cost of its extra instructions and output.